Anthropic's Founder's Playbook offers an antidote to confirmation bias that AI has amplified: the same tool, pointed in the opposite direction. According to the playbook, AI will pressure-test a startup idea just as thoroughly as it validates one. The guide adds that when research and structured adversarial thinking surface evidence that the idea needs revision, the founder should read this as the signal to pivot.